City/region and country/region are the two levels at which location is estimated on consumer plans like Claude Free, Pro and Max. A country/region estimate, drawn from the IP address plus other signals, belongs to Anthropic's mandatory collection for security and anti-abuse, which stays on. A city/region estimate, which Claude may draw from the IP address, belongs to the optional collection that serves product features such as web search and can be turned off.